The bootstrap prompt for a Claude Fable 5 memory system (a location where the model saves lessons for later runs) has the model review past sessions and seed its own notes:

```text
Reflect on the previous sessions we've had together. Use subagents to identify core themes and lessons, and store them in [X]. Make sure you know to reference [X] for future use.
```

The developer replaces `[X]` with the storage location. The same name appears twice, once as the destination for the lessons and once as the place to consult in future work.